Prompt caching multipliers and the data residency multiplier both stack on Claude fast mode prices. Fast mode is the higher-output-speed option requested with `speed: "fast"`, and its listed rate per million tokens, such as $8 USD input and $40 USD output for Claude Opus 5.5, is the base to which those multipliers are applied. The listed price is therefore not always the final rate for a request.